**Decision guide: should an MCP server send WWW-Authenticate on a 401?**

This guide applies the reasoning of SEP-985, a Model Context Protocol (MCP) proposal created on 2025-07-16. SEP-985 is Final and kept as a historical record, and the current MCP specification and changelog take precedence over it.

**The default is to send the header.** SEP-985 says servers SHOULD return the WWW-Authenticate header, the HTTP response header that can point a client to the server's OAuth 2.0 protected resource metadata. RFC 9728 only says MAY. The proposal picked the stronger word because the header eases features such as incremental authorization: when a requested tool needs more scopes than the client holds, a WWW-Authenticate challenge can name them.

**The case for omitting it comes from infrastructure.** Many large-scale, dynamic, multi-tenant environments run a centralized authentication service that is separate from the backend resource servers. Injecting the header from those backends is non-trivial. SEP-985 argued that accepting only the header would impose significant communication overhead between components, especially where hundreds or thousands of MCP instances are created and destroyed dynamically. Discovery through a well-known URL gives these deployments another path.

**Omitting it depends on client behavior.** The same rule says clients MUST interpret the header and fall back to probing for metadata when it is not present.

| Party | Effect of the fallback option |
| - | - |
| Server developers | They avoid complex header injection, and integration in distributed environments is simpler. |
| Client developers | They must implement metadata discovery for the case where the header is absent, which adds complexity. |

A server that can emit the header is encouraged to do so, while one for which it is infeasible can rely on the fallback.